Getting a Claude Managed Agents session from a queue into a sandbox on the user's hardware takes two steps in the claude-quickstarts OpenShell demo. First a machine claims the session from the self-hosted environment, which acts as a work queue. Then a script, passed through the `--on-work` option, launches the worker in the NVIDIA OpenShell sandbox belonging to that session. The worker command is `ant beta:worker run`, and the host process that claims sessions and calls the script is `ant beta:worker poll`.